**Design note: wrapping Anthropic Python SDK calls that return managers, decoders, binary responses and pages**

Our service wraps the Anthropic Python SDK, and the first draft assumed that every call returns one plain object describing one thing. Several methods return a wrapper type instead, so the adapter layer handles them as separate cases. Throughout, `client` is an SDK client instance.

*Streaming.* The streaming method on the Messages resource is `client.messages.stream(*args)`. What comes back is `MessageStreamManager[MessageStream]` or `MessageStreamManager[MessageStreamT]`, and the adapter's annotation has to allow for both.

*Batch output.* Results for a message batch come from `client.messages.batches.results(message_batch_id)`, which requests GET /v1/messages/batches/{message_batch_id}/results. Its type is `JSONLDecoder[MessageBatchIndividualResponse]`, a decoder parameterized by the individual response type.

*File content.* A file's content is fetched with `client.files.download(file_id)`, over GET /v1/files/{file_id}/content, as a `BinaryAPIResponse`. The neighboring call `client.files.retrieve_metadata(file_id)` uses GET /v1/files/{file_id} and returns `FileMetadata`, so it belongs in the plain-object path.

*Lists.* The list methods that we use come in two page types, and the adapter must keep them apart:

| Page type | Methods that return it |
|---|---|
| `SyncPage` | `client.messages.batches.list`, `client.models.list` |
| `SyncPageCursor` | `client.files.list`, `client.skills.list`, `client.skills.versions.list` |

*Decision.* The adapter gets five dedicated branches: stream manager, JSONL decoder, binary response, `SyncPage` and `SyncPageCursor`. Calls that return a single object, such as `retrieve_metadata`, pass through unchanged.